**Permissions and ownership for `data/connect-token`? Docker Compose, Claude Enterprise MCP tunnel, storing a token for the correct tunnel after an ID mistake.**

Mode `0400`, with owner and group both `65532`. This command, run from the deployment directory, prompts for the token and sets all three:

```bash
(
  sudo -v && printf 'Connect token: ' && read -rs TOKEN; echo
  [ -n "$TOKEN" ] && printf %s "$TOKEN" |
    sudo install -m 0400 -o 65532 -g 65532 /dev/stdin data/connect-token &&
    sudo ls -l data/connect-token
)
```

Look at the listing it ends with: the current time and a size above zero mean the token was saved. Get the token from an Owner on the correct tunnel's page, and skip the step where your token is already there. On an added host, wait until a later step of the correction asks for it.